Read-Only Content Inspection is step 4 of the evaluation process in the mcp-builder skill's MCP Server Evaluation Guide, in Anthropic's anthropics/skills repository. After the API and tools are understood, the author uses the MCP server's tools to identify specific content, such as users, channels, messages, projects and tasks, for creating realistic questions. No tool that modifies state should be called. The guide says to parallelize the step with individual sub-agents pursuing independent explorations, and to ensure that each performs only read-only, non-destructive and idempotent operations.